Should a subtitle-cleanup script contain code that loads credentials? Mei is writing one in Python for a documentary studio, has already signed in to Claude Platform from her terminal, and is about to build a small helper that passes her login to the client.

She doesn't need the helper. After `ant auth login`, the sign-in command of the `ant` CLI, both the Anthropic SDK and the CLI use her credentials automatically. The Python client is created with no arguments:

```python
import anthropic

client = anthropic.Anthropic()
```

One exception applies: the automatic use of the CLI sign-in holds unless the `ANTHROPIC_API_KEY` environment variable is set. The SDK and the CLI read that variable automatically too. So if Mei intends her script to run under her browser sign-in, she checks that `ANTHROPIC_API_KEY` isn't set in the shell where she runs it.